After six farm visits in a day, an agricultural seed salesman has notes from every conversation and no energy left to write to each grower. Some messages go out a week late, and some never do.

Automated Follow-Up Emails is the Badger AI feature aimed at this gap. It appears in the Badger Maps (Standard) listing in the Claude marketplace, where Badger Maps presents Badger AI as the AI layer of its field sales platform. According to Badger Maps, Badger AI reads the rep's meeting notes and automatically drafts and sends personalized follow-up emails to every customer. The feature as described covers both steps, the writing and the sending. Badger Maps gives its reasoning as "Deals die in the silence between meetings," and says the goal is that the right message goes to the right person at the right time without effort from the rep.